**Q: I'm new to claude-for-manufacturing. A customer emailed dimensions with no drawing attached. What should the geometry estimate look like?**

The plugin's geometry estimate contract calls this path A: text specs, no drawing. It supports only a ROM, which the customer document calls a budgetary estimate. Since no drawing revision exists, `drawing_revision_priced_to` is null, and the model's `origin` is `built_from_text`. Each feature carries `reading_basis: from_text`. Something the email leaves out, such as a bore tolerance, is listed in `unreadables`, because a firm price depends on it.

```yaml
geometry_path: A
drawing_revision_priced_to: null
model: { origin: built_from_text }
features:
  - { type: through-bore, count: 1, dimension: "Ø0.500 in", tolerance: null, tolerance_driver: false, surface_finish: null, reading_basis: from_text, source_ref: "rfq email, para 3" }
unreadables:
  - { what: "bore tolerance", where: "rfq email, para 3", why: "no tolerance stated and no drawing; a firm price depends on it" }
```